**One request, one decision, and room to think**

Priyanka collapsed her six-step grant-screening agent into a single batched call on the Claude API. She wants a decision tool called every time, so she is tempted to force the call.

The Claude Cookbook guide "Cost Optimization on the Claude API" (August 2026) deliberately leaves `tool_choice` out of its batched one-shot request, because forcing a tool call suppresses the thinking pass. Its user message instead tells the model to decide by calling exactly one terminal tool, meaning a tool that records the verdict. The request runs on Sonnet with adaptive thinking and medium effort, and `max_tokens` is 16,000 because a single request carries the whole loop's thinking. In Python:

```python
params = {
    "model": SONNET,  # the Sonnet model ID
    "max_tokens": 16_000,
    "thinking": {"type": "adaptive"},
    "output_config": {"effort": "medium"},
    # no tool_choice: forcing a call suppresses the thinking pass
    "tools": terminal_tools,  # decision tools only
    "messages": [{"role": "user", "content": case_file}],
}
```